**Q: Skills in Claude Code or via the API: possible?**

Yes to both, with conditions on the API side. Skills are folders of instructions, scripts, and resources that Claude loads dynamically to handle specialized tasks in a repeatable way, and they are available in Claude Code.

For the API, skills are available in beta to all API users who use the code execution tool. Two things follow for a developer building on the API: the integration has to use the code execution tool to get skills, and skills support there carries beta status.